**I want local project threads in plan mode, not auto mode. How do I configure that?**

For a Claude Code project thread (public beta) running on your computer through Remote Control, it takes two settings. First disable auto mode: start `claude remote-control` with `--settings` and a file that sets `disableAutoMode` to `"disable"`.

```bash
claude remote-control --settings my-settings.json
```

Here `my-settings.json` is an example name for your own file.

With auto mode disabled, `permissions.defaultMode` can select a different mode, such as `default`, `plan`, or `dontAsk`. For your case, set it to `plan`. That setting can live in the same file or in that computer's Claude Code settings. Any permission prompt the thread raises waits for your answer inside the thread.